**400, 429 and 529 errors on a client-side fallback retry**

A 400 error can appear when the Claude SDK refusal fallback middleware retries a refused fast mode request on a model lacking fast mode. The cause is a fallback entry with no `speed` field, which leads to a retry at `"fast"`. Errors 429 and 529 on such a retry are handled differently: one more attempt goes out with `speed` removed. That second chance belongs to entries omitting `speed`; those with an explicit `"fast"` run only at fast speed.